Picture a request that loads 400K tokens of transcripts, or one that must return a 90K-token document. The first exceeds the 200K context window of Claude Haiku 4.5 (`claude-haiku-4-5`), and the second exceeds its 64K output cap. A developer who wants to stay with a Haiku model on the Claude API can use the version that offers 1M context and 128K max output, which is Claude Haiku 5.5, called as `claude-haiku-5-5`.